A code-review tool built on the Claude API has thinking in use, yet its comments only skim the surface. Should the developer edit the prompt or change a setting? The order is fixed: prompt-based steering of Claude's thinking comes second. What comes first is a higher level of the control over tokens spent on the full response, which also covers the frequency and depth of thinking. That control is effort.